**Q: Commands to install the Claude for M365 deployment plugin?**

A: Two commands go in your shell and one goes inside Claude. The plugin is named `claude-for-msft-365-install`, and it is published in the financial services marketplace, so add that marketplace first and then install from it:

```bash
claude plugin marketplace add anthropics/financial-services
claude plugin install claude-for-msft-365-install@claude-for-financial-services
```

The setup wizard is a slash command, so start it from inside Claude rather than from the shell:

```
/claude-for-msft-365-install:setup
```

The wizard then walks you through the third-party connection path you chose for the Office add-in: LLM gateway, Bedrock direct, Vertex AI direct or Foundry direct.